**Locating the guidance in a C# or Go response**

In the C# and Go SDKs for Claude, guidance that a stronger model gave mid-generation shows up in the response's `Content`, the field otherwise written `content`. What the working (executor) model got from that exchange is the advice text only. The advisor's thinking never passes to it. With the advice received, the executor resumes its generation. The block to look for is `advisor_tool_result`, produced by the beta advisor tool.